`--plaintext-header-set` is a flag of `srt-proxy`, the standalone HTTP proxy in Anthropic's Sandbox Runtime (srt). It permits allow verdicts from the decider, the separate process that approves each request, to set headers on plain-HTTP requests. The flag is off by default, and the reason for that default is that a credential should never travel in cleartext.

```sh
srt-proxy --lifeline-fd 3 --listen-fd 4 --decider-fd 5 --ca-fd 6 \
  --plaintext-header-set
```